**A stale copy of a refresh token can cut off billing access**

Picture two workers sharing one customer's credentials: the first refreshes, and a minute later the second sends the old value that it cached. More than 30 seconds have passed since that token was replaced, so Claude Platform OAuth, now in beta, revokes every token on the `billing:attribution` connection, even the access token that the first worker just received. The trigger is the late reuse of a `refresh_token` that a refresh has already replaced.